**Any 400 from the Claude API that mentions thinking should get `prefix_mismatch_behavior: "drop_block"`, shouldn't it?**

Only one error is meant for that setting: the 400 whose message says "The block is bound to a different conversation", raised when content before a thinking block changed. Several others look related but are different problems, and `prefix_mismatch_behavior` might not clear them. These include a message that ends right after "Invalid `signature` in `thinking` block", one that says "cannot be modified", one about `budget_tokens`, and one about `temperature` or a prefilled reply. The signature case is easy to confuse because the binding error begins with the same words and then continues. Check for the full phrase before applying the setting, which also requires the `thinking-binding-controls-2026-08-01` beta header.